**Q: If I take a selfie to verify my age for Claude, doesn't the verification company just keep my face on file forever? That's what I've always assumed happens.**

That isn't how Claude's age verification works. The provider running the check, either Yoti or Persona, deletes your selfie after your age is checked. The same deletion applies to document images, such as a photo of your passport or driving license, and to any biometric information. Anthropic doesn't store your ID or image either. What Anthropic does keep is the result of the check and details about it, which can include the method you used.